Up to 512 characters of random data can be attached to an authorization request in signing in with Claude (beta), and the same data comes back from `auth.claude.com` in the ID token. Once an app includes it, checking the returned value is the app's job. The parameter for this is `nonce`, and its status for sign-in is recommended.